# Reading an inherited Claude API codebase by its identifiers

A developer who takes over an unfamiliar integration can learn which Claude API features it uses by searching for a few names. Each name points to a feature and to the questions worth asking next.

| Search term | Feature | What to verify |
| --- | --- | --- |
| `budget_tokens` | Extended thinking | That the value meets the parameter's requirements |
| `tool_choice` | Tool use | The option chosen, the tool definitions, the result handling |
| `cache_control` | Prompt caching | Whether requests actually hit the cache |

A match on `budget_tokens` means the code configures extended thinking. The parameter has its own requirements, so compare the value against the Extended Thinking page on platform.claude.com, which also has usage examples.

Finding `tool_choice` shows that the application uses tools. Trace the two other parts of tool use from there: the definitions, which follow the tool definition schema, and the code that handles tool results. Claude Platform also offers async tools, which are documented alongside the tool use overview. Separate pages cover how to make tool calls async, the async tool loop, safe handling of async tool output, management of async calls, use with other features, and errors.

The presence of `cache_control` shows only that someone set up prompt caching. It does not prove that each request is served from the cache. When a request misses, cache diagnostics is the Claude Platform feature that helps find the reason. The Cache Diagnostics page explains how to use it and is the place to check for any beta header it needs.